The escalation matrix in SEP-2148 (MCP Contributor Ladder, created 2026-01-15) routes technical disagreements in the Model Context Protocol project according to where they arise. A dispute in a pull request (PR) goes first to the Maintainer in scope. One in a Working Group (WG) goes to the WG Lead, and one in an Interest Group (IG) goes to the IG Facilitator. In all three cases the second escalation is a Core Maintainer and the timeline is 5 business days.